"Who came up with this forecast?" a client asks a consultant halfway through a presentation, and the slide shows a growth number with no trail behind it. For his next engagement he wants every statistic traceable to the report and the person who produced it. IDC Quanta, a connector in the Claude marketplace that gives Claude access to IDC's research library, is described as keeping that trail. Its listing says every figure is linked to the original IDC document, "so the analyst behind the number is never lost." In practice, he asks Claude a plain-language question about market sizing or forecasts through IDC Quanta, then follows the link attached to a figure to reach the IDC document it came from. That document is what he cites when the client asks again.